**When Python idiom and cross-SDK parity disagree**

Choosing a context manager over a `close` hook is an example of Python idiom beating parity with other SDKs, and the pull request is the place to mention such a choice. Short of a conflict like that, contributors to Anthropic's Python SDK aim to line up with the TypeScript and Go SDKs in five areas: names of helpers and options, defaults, telemetry tags, strings the model sees, and environment variables. Code comments stay free of remarks such as "matches the Go SDK". These rules come from CLAUDE.md in anthropics/anthropic-sdk-python.